**The Claude apps gateway usage meter**

The usage meter is the part of a Claude apps gateway that tracks spending for spend limits. After each response, it reads the token counts and adds the cost to the daily, weekly, and monthly counters. Its amounts are USD estimates, so for billing they should be reconciled against the provider's usage reporting. If a streamed response ends without the upstream provider's final token counts, the meter estimates the output at about four characters per token.